Marcus, a paralegal who mostly drafts employment letters, has been handed a legal plugin by a colleague. He wants to know whether it fits his work before he spends time on setup.

The plugin is ai-governance-legal, from Anthropic's claude-for-legal GitHub repository. It is for people who run AI governance, and its setup preamble names four kinds of work: use-case triage, impact assessments, vendor AI review and policy monitoring.

Its cold-start-interview skill, the interview that learns how a team works, states this audience at the start of its preamble, so Marcus can judge the fit at once. For someone outside that area, the preamble asks "Not your area?" and points to another command:

```
/legal-builder-hub:related-skills-surfacer
```

Since employment letters are not among the four kinds of work, that command is his next step.